**Permission mode on resume**

A Claude Code cloud session's permission mode carries over when the session resumes. Claude Code restores the mode the session was in for two situations. The first is reopening a session whose Anthropic-hosted environment expired. The second is sending a message to a session on an organization's self-hosted environment after the runner released it while it was idle. In either case, the session continues under the mode it had before.